**Where the $556 figure for Claude Opus 5.5 comes from**

*I saw $556 quoted for a batch of subleases on Claude Opus 5.5. How does that break down?*

That number is the estimate in Anthropic's legal summarization guide for 1,000 sublease agreements, each 300,000 characters long. It has two parts:

- **Input:** 108,000 tokens per agreement × 1,000 agreements = 108 million tokens. At $4.00 USD per million, that is $432.
- **Output:** 6,200 tokens per summary, thinking included, × 1,000 = 6.2 million tokens. At $20.00 USD per million, that is $124.

Adding $432 and $124 gives $556 USD, or about 56 cents per agreement. Treat the total as an estimate: output length changes from one document to the next and between runs, so your actual cost might differ.